**Q: I maintain the error-handling switch in our Go client. Which API error codes showed up in the mid-to-late December 2026 SDK releases?**

Three releases of the Anthropic Go SDK between 2026-12-14 and 2026-12-22 added API error codes:

- Version 2.22.0 (2026-12-14) added `mcp_server_name_invalid`.
- Version 2.25.0 (2026-12-18) added `organization_mcp_servers_disabled`, `organization_media_urls_disabled` and `schema_compilation_rate_limit_exceeded`.
- Version 2.26.0 (2026-12-21) added `cmek_not_approved` to message creation.

Upgrading to 2.26.0 or later brings in all five. Take care not to mix up `schema_compilation_rate_limit_exceeded` with the similar-looking `schema_enforcement_failed`, which 2.26.0 added as a stop reason and which is not one of these error codes.